Reserved Instances, Savings Plans and Committed Use Discounts are the kinds of cloud commitment that one platform lets companies plan, buy and manage across all three of AWS, Azure and Google Cloud. Its stated aim is helping companies understand the cloud and commit to it on the terms best for their business. That platform is Archera, by its own description free and an AWS partner, and it connects to Claude through the Claude marketplace.